Priya is adding a recipe assistant to a meal-kit app, and her coding agent keeps writing Claude API calls from memory that no longer match the current platform. Her workaround has been pasting chunks of documentation into the chat by hand, which she forgets to refresh.

The recommended way for an agent to read current Claude Platform documentation is the Claude Platform docs MCP server, a server that offers the documentation to the agent as callable tools. Its two main tools are `search_docs` and `get_doc`, and it also provides `get_navigation` and `get_api_endpoint`. When `search_docs` and `get_doc` from this server are available in the session, the agent should use them. Priya can stop pasting pages and tell her agent to consult those tools before it writes integration code. A web fetch tool or `curl` is the fallback if the tools are missing or a call fails.